**Our real data access is still pending. I'm guessing we can start on the eval harness anyway with made-up data?**

Yes, that matches Anthropic's advice. "Don't let infrastructure slow down your agent build" (December 14, 2026) recommends building the evaluation harness, the system that runs test cases against the agent and scores the results, on synthetic data in parallel with work on the rest of the agent stack. The harness stays useful once the agent is live, too. After launch, the article says, you can reuse it as a regression test whenever you change the model, the prompt, or a tool.